Hassan, a front-end developer, uses Claude Code inside VS Code. Old notes from a teammate said that, to see the classifier-checked mode in the list of modes, he first had to turn on the setting for skipping permissions, which he did not want to do.

The mode he was after is auto mode, in which a classifier evaluates Claude's actions, and the notes were out of date. In Claude Code 2.1.154, released May 28, 2026, auto mode in VS Code stopped requiring the bypass-permissions setting in order to appear in the mode picker. Hassan could leave that setting off and choose auto mode from the picker.

The same release added a dismissable notice on the VS Code new-session screen that explained auto mode the first time it was active.